**Managing conversations in the Claude app: delete, rename and bulk delete**

The Claude app offers three ways to manage a conversation history. Delete removes one conversation, Rename gives one conversation a different name, and bulk deletion removes several conversations in a single action. The first two are reached from an open conversation, through the menu under its name at the top of the screen. Bulk deletion works from the Recents list, where the user checks each unwanted conversation and then clicks "Delete Selected".